**Q: We're so close, but our SEP probably won't make MCP's soft freeze. Would they hold the release for us? If not, do we start over?**

The release will not wait, because the Model Context Protocol specification release date does not move for unfinished proposals. A SEP (an MCP proposal) that misses soft freeze, 2.5 months before release, is considered for later releases instead.

Your SEP generally keeps its status. If it was already accepted, it stays accepted unless a substantial redesign requires another review. If it was still awaiting a decision, it keeps its status and returns to the SEP review queue. A spot in a later release is not automatic, since inclusion depends on how ready the proposal is and on that cycle's scope.